**Q: We have video working with the Zoom Video SDK for Web, and now the team wants chat, recording and captions. Where do those features live?**

Each one has its own client, reached through an accessor method in the Zoom Video SDK for Web:

- `getChatClient()` returns the ChatClient, used for sending and receiving messages.
- `getRecordingClient()` returns the RecordingClient, used for cloud recording. Recording is host only.
- `getLiveTranscriptionClient()` returns the LiveTranscriptionClient, used for live captions.

The host-only limit matters when you plan your recording controls. The Zoom plugin's video-sdk/web skill, in Anthropic's knowledge-work-plugins repository, has an example file for each feature: `examples/chat.md`, `examples/recording.md` and `examples/transcription.md`.